The results screen of a stargazing planner shows something like an object dump where a sentence about tonight's sky should be. Its Java code passes `block.text()` straight to the label, expecting a string.

In the Claude API Java SDK, a reply's `content()` holds `ContentBlock` items of different variants, including thinking blocks and text blocks. The accessors `block.thinking()` and `block.text()` each return an `Optional<T>`, so reaching the string takes two steps. First the `Optional` is opened with `.ifPresent(...)` or `.stream().flatMap(...)`. Then `t.thinking()` reads a thinking block and `t.text()` reads a text block:

```java
for (ContentBlock block : client.messages().create(params).content()) {
    block.thinking().ifPresent(t -> System.out.println(t.thinking()));
    block.text().ifPresent(t -> System.out.println(t.text()));
}
```

When only the answer is wanted, the stream style picks out the text blocks:

```java
client.messages().create(params).content().stream()
    .flatMap(block -> block.text().stream())
    .forEach(t -> System.out.println(t.text()));
```